**I'm new to Agent Skills and learn best from examples. What does a weak description look like next to a good one?**

Take a skill for tabular data. The `description` field in its `SKILL.md` frontmatter is what agents mainly use to decide whether to load it. Here is that field before and after optimization:

```yaml
# Before
description: Process CSV files.

# After
description: >
  Analyze CSV and tabular data files — compute summary statistics,
  add derived columns, generate charts, and clean messy data. Use this
  skill when the user has a CSV, TSV, or Excel file and wants to
  explore, transform, or visualize the data, even if they don't
  explicitly mention "CSV" or "analysis."
```

The first version is three words and says nothing about when to act. The second lists what the skill can do, then tells the agent "Use this skill when" and names the situations.